**Q: New to this. I spotted a folder called `_template` under `extend/` in the Agent SDK workshop repo. What is it, and should I edit it in place?**

`extend/_template` is the starter directory for a new breakout, meaning an agent of your own that lives under `02-breakouts/` in the `anthropics/agent-sdk-workshop` repository. The procedure is to copy it under a new name and make your edits in the copy:

```bash
cp -r extend/_template 02-breakouts/my-agent
```

In this example the new breakout is called `my-agent`. After copying, edit `02-breakouts/my-agent/config.py` to pick tools and write a prompt, add JSON to `02-breakouts/my-agent/data/`, and run `./workshop breakout my-agent`.